Batch processing and analytics on past Zoom meetings need no live event feed, and the Zoom plugin for Claude handles them with a single skill, `zoom-rest-api`. The developer retrieves the meeting and, once it has ended, polls for reports. This is the Reports API pattern. In the plugin's event-subscription guide it is described as account-level in scope and low in setup complexity, with latency listed as N/A because the data it returns is historical.